**Using AWS credentials to read a session resource**

An AWS access key ID, secret access key and session token can take the place of an Anthropic API key when curl fetches a Managed Agents session resource. The key pair goes to `--user`, the token goes in `x-amz-security-token`, and the workspace ID travels in its own header:

```bash
--aws-sigv4 "aws:amz:$AWS_REGION:aws-external-anthropic" \
--user "$AWS_ACCESS_KEY_ID:$AWS_SECRET_ACCESS_KEY" \
-H "x-amz-security-token: $AWS_SESSION_TOKEN" \
-H "anthropic-workspace-id: $ANTHROPIC_AWS_WORKSPACE_ID"
```

This is AWS SigV4 authentication, as used in the Claude Platform on AWS example for the beta Get Session Resource endpoint.